Proof that an ID token really came from Anthropic takes the form of a signature, and each token issued by a Claude sign-in carries one. The feature is in beta, so its behavior can change. An app verifying that signature will encounter one of two algorithms. If the app has been switched in the Claude Console, the algorithm is RS256; if no switch has been made, Anthropic signs with ES256.